The urgency dimension of the lead-triage skill, part of Anthropic's Small Business plugin, runs from 0 to 25 and includes a keyword signal worth +15. It fires when a HubSpot note on the lead contains "urgent," "ASAP," "deadline," or "budget approved". The signal has a condition: the note bodies must be fetched and read. The contact field `num_notes` is only a count of notes, so it cannot trigger the +15 on its own.